Two colleagues at a regional bookstore chain want numbers from the same warehouse. Dev writes queries every day and just wants a way to run them while working with Claude. Anika, who handles marketing, does not write queries and wonders whether there is anything for someone who starts from plain words.

The dbt plugin for Claude, which lets users discover, query, run and manage dbt projects directly from Claude, lists two tools for SQL work on its marketplace page:

```
execute_sql
text_to_sql
```

Going by the names, `execute_sql` matches Dev's need to run SQL, and `text_to_sql` matches Anika's starting point of text. Both come with the same plugin, so the two of them can add it from claude.com/marketplace/plugins/dbt using "Add to Claude."